The status page of a dental-supply company's staff portal prints "Approved by your manager" for every granted ask for more Claude budget. One manager objects that she never touched the item shown under her name.

The label claims more than the data supports. The portal reads spend limit increase requests from the Spend Limits API for Claude Enterprise organizations, where `approved` means only that the request was resolved with approval. That can happen in three ways: an admin approved it explicitly, another admin action raised the member's spend limit, or Anthropic support raised a spend limit on the organization's behalf. Neutral wording such as "Approved" covers all three. An `approved` request also has `spend_summary` set to `null`, so the portal should take the member's current limit from `GET /v1/organizations/spend_limits/effective`, using an Enterprise Admin API key with the `read:spend_limits` scope.